A seller who needs a pick list or packing slip text for Etsy orders can get it through the Order Management for Etsy plugin for Claude. One of its skills turns orders into a packing list or a production list, arranged by order or by product, showing options, quantities and the exact personalization. The skill that does this is packing-list.